An Owner's revocation of a certificate authority (CA) is the action that removes trust in a CA added to a Claude Enterprise MCP tunnel. "Owner" here means an Owner or a Primary Owner. The token that was used to add the CA can be revoked separately, but doing so has no effect on the CA, which remains trusted until an Owner revokes the CA itself.